An analytics engineer at an electronics shop builds a dashboard from support conversations on the store's site. The chat window opens and works, yet her code never hears that some conversations ended, so the counts are wrong.

The fast decision tree in the Contact Center Web preflight runbook, part of the partner-built Zoom plugin in Anthropic's knowledge-work-plugins repository, addresses this symptom in Zoom Contact Center integrations. Its entry reads: "Events missing -> listener registered too late or detached unexpectedly." A listener is the handler that receives events.

That gives her two things to inspect. The first is timing, since the runbook says to get the channel service and register listeners or delegates before taking actions. The second is whether something detaches the listener partway through. She confirms the fix with the runbook's probe that callbacks fire on switch and end events without stale state.